**What a Connectors Directory listing changes**

A listing in Claude's Connectors Directory does two things for a connector. It makes the connector discoverable by other people, and it gives the connector a review label. That label is a checkmark if Anthropic has verified the connector, or **Community** if Anthropic has screened it but not reviewed it in depth. A listing does not alter the tools that the connector exposes.